**The feed gave me `resource_details` with just `type` and `id`. Do I copy it into the leaf as is?**

Add `parent` first. In the Access Transparency transparency log (beta), `actor` and `resource_details` have exactly their documented keys whenever the served event carries them: `type` and `email_address` for `actor`, and `type`, `id`, and `parent` for `resource_details`. Both `actor.email_address` and `resource_details.parent` are always `null`, even when `parent` was absent from the Activity Feed event:

```json
"resource_details":{"id":"msg_01HXAMPLE12345678","parent":null,"type":"message"}
```

The other case is an object that is omitted or served as `null`. Then the entire value is `null`, as in `"resource_details":null`, never an object filled with `null` fields. Expect this often, since many access events have no `resource_details`.